**Telemetry sent without helper headers from Claude Code**

Telemetry keeps flowing from Claude Code in the terminal even when the script meant to provide its headers never executes, and the difference is that those headers are missing. In an organization managing Claude Code from the Enterprise Admin Console, the `/status` command tells the developer what blocked the script. The script in question lives on the console's **Telemetry & updates** page under the name **OTLP headers helper script**.